**Q: If I copy the issue triage YAML from the Claude Code Action solutions guide, that one file is all my repo needs, right?**

Not quite. The triage example also requires two scripts to exist in your repository: `scripts/gh.sh` and `scripts/edit-issue-labels.sh`. The first is how Claude views issues, searches them and lists labels, and the second adds labels. Examples are in the `scripts/` directory of the anthropics/claude-code-action repository.

These two scripts are the only entries in the workflow's allowed tools list, which is passed through the `claude_args` input:

```yaml
claude_args: |
  --allowedTools "Bash(./scripts/gh.sh:*),Bash(./scripts/edit-issue-labels.sh:*)"
```

The example workflow includes an `actions/checkout@v4` step ahead of the `anthropics/claude-code-action@v1` step.